A parser written for a plugin's owner can be reused for a marketplace's owner, because the Claude Enterprise Plugins API gives both `owner` fields one shape. A cached marketplace name also stays valid, since `name` cannot change while the marketplace exists. Code that branches on `source` has four cases to cover: `github`, `gitlab`, `public_git` and `manual`. These fields belong to the `plugin_marketplace` object, whose other fields besides `type` are `id`, `created_at`, `default_installation_preference` and the synchronization trio `sync_status`, `last_sync_ended_at` and `last_sync_read_sha`.